**Choosing a pedagogy setting for the legal-clinic plugin**

The pedagogy dial controls how much work the skills in Anthropic's legal-clinic plugin (GitHub repository anthropics/claude-for-legal) do for law students. The plugin's cold-start interview, its one-time setup, calls the dial the most important setting and asks the supervisor to pick Guide, Assist or Teach.

**Choose Assist if the clinic handles high volume.** The skill produces the work product, and students review it, edit it and learn by seeing. The interview describes Assist as the fastest and most productive option, and the least pedagogical.

**Choose Teach if learning is the primary goal.** Here the skill produces no work product. Students draft, the skill asks Socratic questions and gives feedback, and a model is shown only after two attempts. This is described as the slowest option and the most pedagogical.

**Choose Guide for a balance.** The skill supplies structure, students fill in the substance, and the skill gives feedback. Guide is the default, and the interview says most clinics start there.

The answer is written to the clinic's practice profile in this form, and `guide` applies if the supervisor doesn't pick:

```
pedagogy_default: assist | guide | teach
```

**If one setting does not suit every document,** pick a default anyway. The dial can later be set per document type with `/legal-clinic:build-guide`, which helps author a practice-area guide in 5-10 minutes. Such a guide covers intake questions, per-document pedagogy overrides and review gates. The interview offers it, but Claude is told to finish the profile first and not run the command inline. Until a guide exists, the skills follow the chosen default and flag everything client-facing for the supervisor's review.